**`channel.settings.enabled` in the Anthropic Python SDK**

`channel.settings.enabled` is an attribute of the channel object that the Claude Tag API (beta, Claude Enterprise organizations only) returns for a Slack channel. The call below passes only the `slch_` ID, so the value is the stored one, and a setting that the channel inherits is `null` in the JSON. `ANTHROPIC_API_KEY` must hold the Enterprise Admin API key.

```python
import anthropic

client = anthropic.Anthropic()

channel = client.beta.organization.claude_tag.slack_channels.retrieve(
    "slch_011CZkZmRt4vNq8sHbYw2KdX"
)

print(channel.settings.enabled)
```